Oracle AI Data Platform Workbench Spark Connectors reaches beyond the Oracle Autonomous Database family. The Claude Code plugin's listing also names ExaCS, Fusion ERP REST, Fusion BICC, EPM Cloud Planning, Essbase 21c, OCI Streaming (Kafka), OCI Object Storage and Apache Iceberg among the data sources its connector skills cover.